**Can Nimble be tuned for a type of content, like products versus headlines?**

It can, through a feature called focus modes. Nimble, the web search and extraction connector in the Claude marketplace, has five of them: shopping, social, news, geo and general. A focus mode tunes both sourcing and extraction for its domain, so it affects where the data comes from and how it is pulled out. Going by the names, shopping is the match for products and news for headlines. Nimble's listing says the result is that "agents get task-ready data without extra LLM parsing calls," meaning no additional language-model calls to parse what comes back.